**Q: Claude Code dies with `Illegal instruction` inside my x64 Linux VM. The host CPU is recent, so surely the processor can't be the problem?**

It still can be. On x64 Linux, the Claude Code native binary requires SSE4.2, a CPU instruction set. Older processors don't have it, and a virtual machine can hide it from the guest, so the age of the host hardware doesn't settle the question.

Run this inside the VM where Claude Code fails:

```bash
grep -m1 -ow sse4_2 /proc/cpuinfo
```

Empty output means SSE4.2 is missing. In that case there is no native-binary workaround, and alternative install methods won't fix it because they download the same binary.